**I'm writing a pre-flight validator for Claude Tag credential configs. What should it flag?**

Mirror the entries that the Claude Tag API (beta, Claude Enterprise organizations only) refuses. In `allowed_hosts`, flag:

- IP addresses, names without a dot, hosts carrying a scheme or port, and a lone `*`
- `*.` wildcards spanning unrelated owners, like `*.com` or `*.github.io`
- Hosts no credential can reach, such as Anthropic's own
- Hosts or wildcards that overlap a block entry for port 443 in any of your Bundles, even when the overlap involves only some methods or paths

In `path_prefixes`, flag `/` by itself and any prefix that lacks a leading `/`. To match all paths, use an empty list instead. If the API refuses any field on an add request, it stores nothing.